**Q: Testimonials are usually vague. Did any researchers say something specific about what Claude did for them?**

Some did, in quotes Anthropic published for the Claude Team plan for scientists. One researcher said their group took data harmonization projects and standards development efforts "that would have taken a decade to complete and realized them in months." Another, working in medicinal chemistry, said Claude pulls structure-activity trends out of dense SAR (structure-activity relationship) tables and can read chemistry from images into SMILES notation and reaction steps. That group also built a med chem agent using Claude. It reasons over structures, computed and predicted properties, and experimental data to flag liabilities and surface which series are worth advancing. These are the researchers' own reports.